**Two paths from a sandbox pod to its node, and the rule for each**

A Claude Managed Agents sandbox pod on Kubernetes can reach its node in two ways. It can connect straight to an address the node holds, such as a node port of a NodePort or LoadBalancer Service, and the mangle table's `PREROUTING` rule catches that. Its connection can also land on the node after kube-proxy rewrites the destination, which the `INPUT` rule catches. Probes that the node sends to its pods are unaffected by either.

```sh
for tables in iptables ip6tables; do
  $tables -w -t mangle -I PREROUTING 1 -i eni+ -m addrtype --dst-type LOCAL -m conntrack --ctstate NEW -j DROP
  $tables -w -I INPUT 1 -i eni+ -m conntrack --ctstate NEW -j DROP
done
```

The `eni+` match assumes the AWS VPC CNI.